**Claude web search for researchers**

Claude with web search has a use for researchers, Anthropic said when it announced the feature on March 20, 2025. Researchers can search across primary sources on the web, spot emerging trends and identify gaps in the current literature. Anthropic said these activities help them build stronger grant proposals and literature reviews.